**Q: I got "Access blocked" on a Google page while setting up Claude Models on Google Cloud (Anthropic managed). Who in my company can clear it?**

Take it to your Google Workspace or Cloud Identity administrator. When "Access blocked" shows up on a Google page during setup of Claude Models on Google Cloud (Anthropic managed), the remedy is for that administrator to allow the Claude Console in Google Workspace.

In your request, say that you need the Claude Console allowed, and mention that you open it with the **Open Claude Console** button on the Claude page in the Google Cloud console, which redirects to `platform.claude.com`.